**Q: I spotted a typo in the metadata I published for my server in the MCP Registry. How do I edit that version in place?**

You can't edit it in place. Once a version is published to the MCP Registry, its metadata is immutable, similar to how npm treats published versions. To update the metadata, correct your `server.json`, the file you submit to the registry with your server's metadata, give it a unique version string, and submit it. If the typo is in version `1.0.0`, for example, the corrected `server.json` must carry a version string other than `1.0.0` that the server hasn't already used.

The MCP Registry, at `https://registry.modelcontextprotocol.io`, is currently in preview, so breaking changes or data resets may occur before general availability.